**Briefing: how the OAuth settings of `anthropic_beta_vault_credential` are layered**

The Anthropic Terraform provider is public beta software, and later breaking changes may require updates to a configuration. Its `anthropic_beta_vault_credential` resource stores a credential in a vault, and an OAuth credential for an MCP server is described in three nested levels. What is required differs from one level to the next.

At the outer level, `auth.mcp_oauth` requires nothing. Its arguments are `access_token_wo`, `access_token_wo_version`, `expires_at`, `mcp_server_url` and `refresh`, and each one is optional.

The middle level, `auth.mcp_oauth.refresh`, is stricter. Once this block is written, it must contain `client_id`, `refresh_token_wo`, `token_endpoint` and `token_endpoint_auth`. It may also contain `refresh_token_wo_version`, `resource` and `scope`.

The inner level, `token_endpoint_auth`, has the optional blocks `client_secret_basic`, `client_secret_post` and `none`. The first two determine how the OAuth client secret reaches `token_endpoint`, the URL used to refresh the access token. With `client_secret_basic`, the secret is sent using HTTP Basic authentication. With `client_secret_post`, it is sent in the POST body. In both blocks the secret is the value of `client_secret_wo`.

A name ending in `_wo` marks a write-only argument, which never appears in Terraform state or plan output and needs Terraform 1.11 or later. `client_secret_wo` is such an argument, and it is also marked sensitive. Because Terraform has no stored copy to compare against, a reviewer who sees a new client secret in a configuration should check that `client_secret_wo_version` changed with it. That change is what sends the configured secret to the API in place.